**Scope labels for Claude Code settings keys**

Each Claude Code settings key has a scope, which names the files that the key can go in. `User` is `~/.claude/settings.json`, `Project` is `.claude/settings.json`, and `Local` is `.claude/settings.local.json`. `Managed` refers to the settings an organization deploys. A key marked `Any file` is accepted in all four of those places. `Global config` marks the short group of keys that Claude Code keeps in `~/.claude.json` instead of a settings file.